Freight quotes at a small shipping broker come from a Go service that calls the Claude API. The service is new and has no usage history, so the lead engineer opens a ticket to design a permanent "cache testing module", while a colleague offers a generic test script written in another language.

Something smaller fits: a cache probe, written as a scratch script for the project's own stack, which here means Go. It is disposable code with one job. It sends one representative quote request twice, byte-identical, prints `input_tokens`, `cache_creation_input_tokens`, `cache_read_input_tokens` and `output_tokens` for both responses, and exits non-zero if the second response read nothing from the prompt cache. A team working in another language would write the same script in that language. Each run spends real tokens and may execute the project's tools.